Direct network connections from a shell command in Claude Code's Bash sandbox are blocked by the operating system by default. The command's traffic goes instead through a proxy on your own computer, which compares every host with the domains you have allowed and denied. That check is made on hostnames, so domain fronting remains a possible gap. Claude Code calls this intermediary the sandbox network proxy.